GovTribe, a Claude marketplace integration for government procurement and spending data, includes tools for vendors, contacts, files, news and categories. Search_Vendors and Search_Contacts cover vendors and contacts. Search_Government_Files and Search_Government_Related_News_Articles cover government files and government-related news articles. Two category tools complete the group: Search_Naics_Categories for NAICS categories and Search_Psc_Categories for PSC categories.